**Glossary: Four Markdown Files in an AI-Native SDLC**

Anthropic's article "The path to an AI-native SDLC" rates each lifecycle stage as Crawl (people prompt), Walk (people approve) or Run (people set limits or policies). Four files recur in its suggested progression.

**intent.md** states what to build and addresses a Plan-stage problem: ideas stalling or losing context before product owners decide. A Crawl team has a product owner draft a PRD with Claude instead. At Walk, someone asks Claude for intent.md through a governed skill, and the product owner accepts or closes it. At Run, the product organization ships its definition of an intent as a plugin; Claude drafts the file automatically, and it is merged into the git feature branch for Claude Code to treat as a source of truth.

**spec.md** is a single document covering requirements and design. At Walk in Design, an accepted intent.md triggers Claude to write it while applying policies maintained by security, compliance and privacy teams. At Crawl, those assessments are separate from the design doc an engineer makes with Claude.

**CLAUDE.md**, at Walk in Test, tells Claude to run the build, tests and lint before calling work done; engineers step in if Claude is stuck or needs a decision. Run adds pre-PR verification loops with skills like /code-review (finding bugs) and /verify (checking the change works in the app), plus evals on real tasks that show whether setup changes help or hurt.

**REVIEW.md** guides Claude's review of every PR at Walk in Deploy. Claude also helps diagnose CI failures, and a slash command like /ship opens a PR and has Claude handle comments and failed checks. A code owner approves every PR, and a hook blocks Claude's Bash deploy commands until a release manager approves.